**Q: Can Claude decide by itself how much to reason? What's that called, and which models have it?**

The feature is adaptive thinking, and it lets Claude determine when to think and how much reasoning each request needs. Claude 4.6 and later models support it, as does Claude Mythos Preview. Turn it on in a Claude API request with this setting:

```text
thinking: {type: "adaptive"}
```

It is the choice for agentic work. Multistep tool use, complex coding, and long-horizon agent loops are all good fits, and thinking in general is especially helpful for complex multistep reasoning and for reflection after tool use.